The `budget` parameter of Update Session (`POST /v1/sessions/{session_id}`), a beta Managed Agents endpoint in the Claude API, is the session's enforced spend ceiling. An object of type `BetaManagedAgentsBudgetLimit` replaces the budget of a session that was created with one, `null` removes the budget, and omitting the parameter preserves it. The update is allowed in any non-terminated status. A removed budget cannot be added back. This body removes it:

```json
{"budget": null}
```